**Q: Accuracy was all we chased in `/claude-api hillclimb`, and we got it. Finance is asking about our Claude spend, though. Do we need a new eval for that?**

No, keep the eval you have. `/claude-api hillclimb` is the loop that runs an eval, reads the failures, changes the app and runs again. When its goal was neither cost nor latency and one of them still matters to you, there is a follow-on workflow for each. For spend, run `/claude-api cost-optimize`. If the complaint were speed, it would be `/claude-api latency-optimize`. Both use the eval from your hill-climb to check that quality holds while they work on cost or time, so it now guards the accuracy you gained. The hill-climb's final report should name whichever workflow applies.